Prompt caching on Claude Mythos 5.2 has three prices, each stated per million tokens (MTok). A 5-minute cache write costs $10 / MTok, a 1-hour cache write costs $16 / MTok, and a cache read costs $0.20 / MTok. For comparison, the base input price of Claude Mythos 5.2 is $8 / MTok, so either kind of write costs more than ordinary input while a read costs far less. The $0.20 read rate is this model's figure; cache read prices differ across Claude models.